**Before you revoke a tunnel CA or repeat setup**

An administrator who is thinking of revoking a certificate authority (CA) on a Claude Enterprise MCP tunnel, or of running setup once more, should first confirm that a documented step or fix calls for it. Without that prompt, neither action should be taken. If the repair involves the tunnel's page in claude.ai, someone with the Owner or Primary Owner role opens it, starting at https://claude.ai/admin-settings/tunnels, which is **Organization settings > Tunnels**.